**Q: So by the tips in Anthropic's `performance-review` skill, "Improve communication" is too vague to count as development guidance?**

A: Right. The skill, which is part of the human-resources plugin in the GitHub repository anthropics/knowledge-work-plugins, advises making development actionable, and it uses that exact phrase as its example of vagueness. "Improve communication" is vague, it says, while "Present at the next team all-hands" is actionable. The second version names a concrete step that the employee can take. The manager review template carries the same idea: its Areas for Development section asks for specific, actionable guidance, and its Development Plan table has an Actions column for how to get from the current level to the target level.